# Annotated Listing: The Skeleton of a Workflow Follower in Python

The listing follows a Claude Managed Agents session (beta) whose agent starts workflow runs, which are background executions of agent-written programs that coordinate many agents. `client` is a Python SDK client and `session_id` identifies an existing session. Tool handling is left out, so add it if your agents call your client.

```python
open_runs = {}
phase_names = {}

with client.beta.sessions.events.stream(session_id) as stream:      # (1)
    client.beta.sessions.events.send(
        session_id,
        events=[{"type": "user.message",
                 "content": [{"type": "text", "text": "Summarize each file in /reports."}]}],
    )
    for event in stream:
        match event.type:
            case "workflow_run.created":                            # (2)
                open_runs[event.workflow_run_id] = event.name
                for phase in event.phases:
                    phase_names[event.workflow_run_id, phase.id] = phase.name
            case "workflow_run.phase_started":
                phase_id = event.workflow_run_phase_id
                key = (event.workflow_run_id, phase_id)
                print(phase_names.get(key, phase_id))
            case "workflow_run.status_ended":
                name = open_runs.pop(event.workflow_run_id, event.workflow_run_id)
                print(name, event.result.type)
            case "session.status_idle":                             # (3)
                match event.stop_reason.type:
                    case "end_turn":
                        if not open_runs:
                            break
                    case "requires_action":
                        pass
                    case _:
                        print(event.stop_reason.type)
                        break
            case "session.status_terminated":                       # (4)
                break
```

**(1)** The `send` call is indented under the `with` block, which means the stream is already open when the message goes out. Everything after that is iteration over `stream` with a `match` on `event.type`.

**(2)** Three run events supply all the progress output. The creation event carries the run's ID, its name, and its phases. A phase start carries only the phase's ID, so the name is looked up under the pair of run ID and phase ID, and the raw ID is printed when no name is stored. The end event carries `result.type`.

**(3)** Being idle is not the same as being done. Work is complete once every created run has ended and a later `end_turn` arrives that your own request, such as an interrupt, did not cause. The `if not open_runs` test covers the first half; this loop sends no interrupts. `requires_action` continues reading. Other reasons, including `budget_reached`, `retries_exhausted`, and `refusal`, are printed and end the loop, and your own code must handle them.

**(4)** Termination is a separate event with its own exit.